**The Claude desktop app refuses to connect to a Hardware Buddy device that doesn't encrypt its Bluetooth link, correct?**

That's mistaken. The Claude desktop app supports both encrypted and unencrypted Hardware Buddy devices, and it connects whether or not your device requests link encryption. A successful connection therefore doesn't mean the link is protected. The risk comes from what travels over it: transcript snippets and tool-call hints flow across the Bluetooth LE link, so an unencrypted device is sniffable by anyone in radio range with a cheap nRF dongle. REFERENCE.md in anthropics/claude-desktop-buddy says for that reason that devices should require LE Secure Connections bonding.